**Notebooks in one repository, runnable apps in the other**

Two of Anthropic's GitHub repositories divide example code by form. Notebook demos stay in anthropics/claude-cookbooks, and apps that can be run belong in anthropics/claude-quickstarts. This division explains the relocation of the Managed Agents MCP server, formerly `managed_agents/cma-mcp` in the cookbooks: because it is an app and not a notebook, it now sits in claude-quickstarts under `managed-agents/mcp-server-typescript`.